A tester for a music-lesson app reports that after leaving a video call and coming back, every "participant joined" notice appears twice. The team lead also has an update scheduled for next week.

Both concerns fall under "Confirm Cleanup + Upgrade Posture" in the Zoom plugin's preflight runbook for Video SDK React Native, found in the anthropics/knowledge-work-plugins repository. On exit, the app should leave or end the session and release its helper and client resources. It should also remove its listeners, and the runbook gives the reason: this avoids duplicate callbacks on rejoin, which matches what the tester saw.

For the scheduled update, the runbook says to re-check SDK version compatibility before deployment updates. It associates inconsistent behavior after an update with a wrapper/native SDK version mismatch.